`created_by.iam_user_actor` describes an IAM user as the creator of a Managed Agents agent on Amazon Bedrock, in the Anthropic Terraform provider's `anthropic_beta_bedrock_agent` data source. It has two read-only Strings. `arn` is the IAM user's ARN at the time of the request, and `iam_user_id` is the user's unique ID. Renaming the IAM user changes its ARN and not its ID.

```hcl
data "anthropic_beta_bedrock_agent" "example" {
  agent_id = "<agent ID>"
}

output "creator_arn" {
  value = data.anthropic_beta_bedrock_agent.example.created_by.iam_user_actor.arn
}
```